An operations lead at a publishing house sends a request to switch off human review for her organization. It is rejected with HTTP status 400, and she wonders whether she formatted something wrongly.

The Claude API's beta Organization API returned the error code `approval_required`. It means that turning human review off needs Anthropic's approval for the organization, and her organization doesn't have that approval. The way to request it is to contact Anthropic support.

The error's details object, of type `BetaApprovalRequiredErrorDetails`, has two members:

```
error_code: "approval_required"
field: string
```

The `field` string names the request field that needs the approval. She copies that value into her message to Anthropic support, so it is clear which part of her request was blocked.